The Custom Language Model (CLM) framework was developed by Innovative Solutions, an AWS Premier Tier Services partner, in collaboration with Humach, a customer experience solutions provider. It serves both Humach-specific and customer-specific interactions. According to the Claude case study on Humach, the solution is powered by Claude in Amazon Bedrock and integrates various AI functions into Humach's platform, which is named mAI Pilot.